Final-response, per-turn and whole-trajectory grading are the three options when an eval input for a Claude app is a multi-turn conversation. The first looks only at the last response, the second judges each assistant turn independently, and the third assesses the trajectory as a whole. The choice should be pinned down while defining the eval's inputs. Unless the person who owns the eval explicitly wants per-turn grading, the default is to grade the conversation outcome.